**Is a team of agents necessary for a sales proposal?**

Strictly, no. Researching a prospect's segment, choosing case studies and modeling prices all fit within a single Claude Managed Agents agent that has every tool. Dividing the task buys three things: per-role tool scoping, context isolation (each subagent works in a context of its own), and sequencing decided by a coordinating agent. The Claude Cookbook demonstrated this trade in its May 3, 2026 recipe "Multiagent: coordinate a specialist team", which uses the `multiagent` coordinator config from the Managed Agents beta.